**`${CLAUDE_PLUGIN_ROOT}` in plugin MCP server configuration**

`${CLAUDE_PLUGIN_ROOT}` is one of the path variables available to a Claude Code plugin. In the plugin's MCP server configuration, Claude Code substitutes it and the other path variables in three fields: `command`, `args`, and `env`.

```json
{
  "mcpServers": {
    "db": {
      "command": "node",
      "args": ["${CLAUDE_PLUGIN_ROOT}/server.js"]
    }
  }
}
```

The `args` value here has no extra quotation marks around the variable. None are needed, because each element of `args` is passed to the server as one argument.